**How do I identify the thread in a Claude API session thread webhook?**

*I already key session webhooks on `session_id`. For thread-level events, is that enough, or does another identifier come along?*

Another one comes along. Thread events in the Claude API's beta webhooks carry `session_thread_id`, the ID of the session thread the event refers to, in addition to `session_id`. The three types are `session.thread_created`, `session.thread_idled` and `session.thread_terminated`. Their prefix is `session`, so the deprecated `id` in `data` points at the session and won't identify the thread. Read both named fields, as in this Python example:

```python
data = payload["data"]
if data["type"] == "session.thread_terminated":
    print(data["session_id"], data["session_thread_id"])
```